An export format drafted at a veterinary supply distributor has two columns, "question" and "answer," and it loses everything Claude did between them, such as running a tool and reading what came back.

Session transcripts from the Compliance API hold those steps. A session is a single conversation with Claude, and its transcript is the sequence of user prompts, assistant responses, tool calls, and tool results in that conversation. The export should keep all four kinds of entry in order, with one transcript for each session.

The session endpoints support eDiscovery (electronic discovery) exports and data loss prevention (DLP) enforcement. They are open only to Claude Enterprise organizations, take a Compliance Access Key with the `read:compliance_user_data` scope, and cover some products in beta.